**EU default workspace. How do I submit my Sign in with Claude app for review?**

You can't do it from the Claude Console. If your organization's default workspace is in the EU, the Console is unable to send a Sign in with Claude OAuth app (a beta feature) for review, and the same limit covers changes to an app. Contact [Anthropic support](https://support.claude.com/en/articles/9015913-how-to-get-support) instead, both for publishing the app and for a later change that needs review. Switching to another workspace isn't a way around this, because the Console sends reviews only from the organization's default workspace.